A dashboard assembled in a Claude chat from Sisense charts stays a draft and is never written back to Sisense. Within the conversation, a user may combine charts into a dashboard or open one that already exists, then apply filters or attach an AI summary. This draft-only handling of dashboards is how the Sisense MCP connector works.